`/cost`, the status line, `--max-budget-usd` and the SDK's cost figures were all updated in Claude Code 2.1.296 on October 9, 2026. They began pricing Sonnet 5.5 cache reads at $0.10 per million tokens, where they had used $0.20 before. The new figure was reported for the Sonnet 5.5 model specifically and is not a price for every model.